Inheriting an application built on a previous Claude version often comes with a request to bring it up to date. The first step is finding out which upgrade guides exist for the latest Claude models, such as Claude Opus 5.6 or Claude Haiku 5.5. The Claude Platform documentation answers that with a single page that lists all four guides and points to further help. That page is called "Migration guides".